**I'm wiring up Zoom webhooks for the first time, and I assumed my worker should only accept events that arrive in sequence. Is that what the Zoom plugin for Claude recommends?**

No. The "Meeting + Webhooks + OAuth Refresh Orchestration" guide, part of the partner-built Zoom plugin in anthropics/knowledge-work-plugins, tells you to accept out-of-order events. It handles ordering by having you keep a last-event timestamp named `last_event_ts` and reject stale writes when necessary. A stale write is an update from an older event that would replace newer meeting state. The wording is "when necessary", so the guide does not call for discarding every late event.